**`search_result` blocks as top-level content (Claude Messages API)**

A `search_result` block is a content block that holds your own text with a `source` and a `title`, so that Claude can cite it. In the Messages API, this block may sit directly in a user message's `content` list, which is called top-level content. Returning it from a tool call is the other route. Supported models such as `claude-opus-5-6` cite top-level results when citations are enabled. The feature is stable. Managed Agents differs, because it accepts these blocks only in tool results.

```json
{
  "role": "user",
  "content": [
    {
      "type": "search_result",
      "source": "kb://article-1234",
      "title": "Timeout settings",
      "content": [{"type": "text", "text": "The default timeout is 30 seconds."}],
      "citations": {"enabled": true}
    },
    {"type": "text", "text": "What is the default timeout?"}
  ]
}
```